A week after enabling web browsing for Claude Cowork in the desktop app, the Primary Owner of a retailer's Enterprise organization learns that merchandisers are still pasting competitor pages into Claude by hand. Nobody she asks knew that anything had changed.

What she enabled is the Cowork built-in browser, Claude's own browser in the side panel of the Claude Desktop app. On Enterprise plans, turning on the Built-in browser setting sends no automatic notification to users. Spreading the word is left to the organization, through whatever internal channels it normally uses.

A useful announcement would say that the built-in browser has nothing to install, opens in the Claude side panel, and needs the desktop app open and online.